An interface built on Claude Managed Agents (beta) might have panels for the agent's reply, its tool calls, the results returned by tools and MCP servers, and a subagent's output. From one stream connection, only the reply panel can fill in while the model generates, and only with assistant text from the thread being read. Tool use, tool results and MCP results are never shown ahead of time, and neither is another thread's activity. This limit on live previews is called "one thread, text only".